Harness text is text that an application's agent code adds for a Claude model to read, such as a last-call message or the elapsed time. Some Claude models read it as a possible prompt injection when it appears inside a tool result or straight after one. Because this varies by model, the target model's behavior on the Claude API needs checking before any signal the model sees is added to the loop.